# Code review: two mistakes in a project's Claude Code settings

A teammate proposes this `.claude/settings.json`. The goals are to keep the Artifact tool available and to stop Claude Code from registering its protocol handler, since the team's IT group manages handler registration separately.

```json
{
  "disableArtifact": false,
  "disableDeepLinkRegistration": true
}
```

**Comment on `disableArtifact`.** Please delete this line. The Artifact tool publishes session output as a private web page on claude.ai, and `disableArtifact` is the deprecated way to control it, replaced by `enableArtifact`. Claude Code ignores `disableArtifact: false`, so the line does nothing. Removing the key is how you leave the tool on, and with the key unset the tool follows your account's availability. The `false` also cannot undo a `true` elsewhere. Claude Code still treats `disableArtifact: true` as equal to `enableArtifact: false`, and that `true` switches the tool off for every session its file applies to, with no other file able to turn it back on.

**Comment on `disableDeepLinkRegistration`.** The key is the right choice and the value is wrong. It keeps Claude Code from registering the `claude-cli://` handler with the operating system, and it is intended for environments where such registration is restricted or managed separately. That handler serves deep links, which let external tools open a Claude Code session with a prompt already filled in. The key takes the string `"disable"`, not a Boolean. The project file is a valid place for it, as is any other settings file. Left unset, Claude Code registers the handler.

**Suggested version:**

```json
{
  "disableDeepLinkRegistration": "disable"
}
```